`depth` is a numeric argument of the `anthropic_beta_memories` data source in the Anthropic Terraform provider, and it sets how far below `path_prefix` a memory store is listed. Its default, `0`, lists every memory below the prefix. A value of `1` lists only the direct children, and deeper memories are then grouped into `memory_prefix` items. Each returned item has a `type` of either "memory" or "memory_prefix".

```hcl
data "anthropic_beta_memories" "example" {
  memory_store_id = "memstore_..."
  path_prefix     = "/projects/"
  depth           = 1
}
```